**I use Claude Code during the day and chat on claude.ai in the evenings, and my team also calls a couple of models through the API. Am I right that the Claude status page gives each of those its own uptime figure?**

Yes. The request-based uptime on the Claude status page, which Anthropic announced on December 11, 2026 and which is calculated from the share of requests that succeed, is reported separately for claude.ai, for Claude Code, and for each Claude API model class. On the API side the breakdown is by model class, such as Opus-class or Fable-class, so your team can read the figure for the class it calls.